**Q: Our gateway wants the key in an x-api-key header. Also, our older Claude Desktop on 3P config sets the auth scheme to "sso". Is that still the right way?**

`inferenceGatewayAuthScheme`, available since version 1.3036.0, sets how the gateway credential is sent. The default, `bearer`, uses an `Authorization: Bearer` header. For a gateway that expects an x-api-key header, use the other value:

```
inferenceGatewayAuthScheme: "x-api-key"
```

The `"sso"` value is deprecated. Its replacement is a different key:

```
inferenceCredentialKind: "interactive"
```

Your older configuration isn't broken, because `"sso"` keeps working and no end date has been set.